# Worked Example: Matching Requirements to Claude Code Settings

A team runs Claude Code 2.1.136 on Linux and WSL machines and has written down four requirements. Each one maps to a setting from releases 2.1.129 through 2.1.136.

**Requirement 1: the bubblewrap and socat binaries are installed in custom locations.** The admin uses `sandbox.bwrapPath` for bubblewrap and `sandbox.socatPath` for socat. Both are managed settings for Linux and WSL, added in 2.1.133.

**Requirement 2: the `managedSettings` supplied through the SDK should take part in the policy merge.** Those settings form the parent tier. The relevant control is `parentSettingsBehavior`, an admin-tier key from 2.1.133 that accepts `'first-wins'` or `'merge'` and lets admins opt that tier into the merge.

**Requirement 3: certain actions must be blocked in auto mode even when a user asks for them.** The team places those classifier rules in `settings.autoMode.hard_deny`, added in 2.1.136. Rules there block unconditionally, regardless of user intent or allow exceptions.

**Requirement 4: three skills need three levels of visibility.** The `skillOverrides` setting, working since 2.1.129, offers a value for each case:

| Goal for the skill | Value |
|---|---|
| Hidden from both the model and the `/` menu | `off` |
| Hidden from the model only | `user-invocable-only` |
| Description collapsed | `name-only` |

A skill that people should still find under `/` while the model does not see it gets `user-invocable-only`, since `off` would remove it from both places.